**Why a blocked tool can stay available in Claude Desktop 3P**

A group's policy blocks a tool on a server, but a member can still use it. One cause: the member gets plugin marketplaces from several permission policies, so tool permissions from all their policies are combined, and a higher-ranked policy covers the same server. Per server, only the top-ranked policy's permissions count. These permissions are the **Organization plugin settings** in the Enterprise Admin Console. For users whose marketplaces don't come from several policies, the highest-ranked policy that sets them supplies them, with the organization-wide values as fallback.